**Since upgrading we've removed some access and switched the key that signs grants. What order do I follow when bringing the earlier self-hosted Claude Managed Agents release back: start it, then redo those changes?**

Reverse that order. The old release's files can bring back access that you removed, and they can bring back an earlier signing key. Repeat both kinds of change in those files first, and start the old release only afterward.

The key matters because of how workload authorization grants (beta) work. Your server signs each grant, a short-lived JWT that identifies an agent, and whoever holds the signing key can sign as any agent. A leaked key works until every authorization server drops it.